An internal auditor at an insurer finds a case labeled with a long string of letters, digits and underscores. She wants to know how that label was built and whether it points back to a member.

The prior-auth skill in Anthropic's anthropics/healthcare repository, a Claude Code skill for reviewing prior authorization requests, generates a request ID in Step 1 of its Intake & Assessment subskill, the step that collects the request details. The ID joins the member ID and a timestamp with an underscore:

```
request_id = f"{member_id}_{timestamp}"
Example: "1EG4TE5MK72_20251207_143022"
```

In the skill's example, `1EG4TE5MK72` is the sample member ID and `20251207_143022` is the timestamp. The auditor can read the member ID from the start of the label and the timestamp from the part that follows it.